**Code Mode improvements in Claude Code 2.1.332**

Code Mode in Claude Code received three sets of improvements in version 2.1.332. On resuming a session, Claude is told up front that its earlier script variables are gone. Claude in Code Mode was improved to confirm before discarding worktree changes, to read artifact files before publishing them, and to update an existing artifact instead of creating a second one. Code Mode's tool search also began showing long MCP tool descriptions whole where they fit, because a cut description could lead to wrong calls.